Suppose you have packaged your company's invoice-formatting rules as a directory with a `SKILL.md` file and want Messages API calls on the Claude API to use them. The package first has to be created and uploaded, and the place for that is the Skills API at `/v1/skills`. Afterward, reference this custom Agent Skill in `container.skills` by `type` and `skill_id`, just as you would `xlsx`. Expect it to run inside the code execution tool's sandbox, cut off from the network and unable to install packages while running.